A backend developer at a tutoring company is configuring an HTTP client for Zoom's short-video feature. He needs two addresses before writing any requests: the host that every path attaches to, and the machine-readable specification he can compare his code against.

Both appear in the Clips reference (`clips.md`) of the partner-built Zoom plugin for Claude, found in the anthropics/knowledge-work-plugins repository. It names the canonical OpenAPI JSON for the Zoom Clips API and the base URL:

```
OpenAPI JSON: https://developers.zoom.us/api-hub/clips/methods/endpoints.json
Base URL:     https://api.zoom.us/
```

The OpenAPI JSON is the official Zoom API Hub document that the reference mirrors, so it is the place to confirm a method or path. The base URL is the value he sets in his client. For authentication details, the same reference points to a separate file, `authentication.md`.